Cost savings were reported by 70% of users in a survey about a South Korean AI legal assistant, with 30% describing a "meaningful reduction in costs." Time savings were more widespread, at 92.5% of users, and 46.8% saved more than 30 minutes per hour of work. These survey results appear in Anthropic's case study on Law&Company and concern SuperLawyer, its Claude-powered product.